Webinar attendees get 1080p video in Zoom's Meeting SDK Web Client View (the full-page Zoom UI for web apps) only if the app asks for it, whereas 720p has been on by default from version 2.8.0 onward. As the Client View skill of the Zoom plugin for Claude records, the 1080p setting is the boolean `enableFullHD`, defaulting to `false`, and the 720p setting is `enableHD`. Both go in the options object of `ZoomMtg.init()`.

```javascript
ZoomMtg.init({
  leaveUrl: '/meeting-ended',
  enableFullHD: true
});
```